When a Zoom Rivet app makes API calls without trouble yet its events fail, there are two places to look. One is the event endpoint, whose URL, port or path (`/zoom/events`) may be wrong. The other is the webhook token, which may be bad. This diagnosis for `@zoom/rivet` comes from the decision tree of the Rivet SDK 5-Minute Preflight Runbook in the partner-built Zoom plugin of Anthropic's `anthropics/knowledge-work-plugins` repository.